**Q: What's the tool definition and beta flag for giving a Claude driver model an Opus advisor? Python.**

The Claude API advisor tool is a dict with type `advisor_20260301`, whose `model` field names the more capable advisor model. Append it to the cheaper driver's tools list and enable the beta `advisor-tool-2026-03-01`. This example follows the Claude Cookbook cost optimization guide (August 9, 2026), where `adjudicate` is the notebook's own agent function, `TOOLS` is its existing tool list, and `OPUS` and `SONNET` are model constants:

```python
from functools import partial

advisor = {"type": "advisor_20260301", "name": "advisor", "model": OPUS}

partial(
    adjudicate,
    model=SONNET,
    effort="low",
    cache=True,
    tools=TOOLS + [advisor],
    betas=["advisor-tool-2026-03-01"],
)
```

From there, the driver decides when to consult the advisor, and it may handle borderline cases without asking.